A team lead at a small consultancy has ten minutes before a meeting and needs an outline of how an example research assistant from Anthropic goes from a question to a finished report. The example is the research agent in the claude-agent-sdk-demos GitHub repository, and its `/research` slash command spells out the process.

The command's research strategy has five numbered steps, in this order:

1. Break Down the Topic
2. Parallel Research
3. Source Quality
4. Output Requirements
5. Synthesis

After the five steps comes a separate list titled Quality Standards. The order runs from splitting the topic into subtopics, through searches by researcher subagents (helper agents that each take one subtopic), to saving notes and finally having a report-writer subagent produce a synthesis. The whole outline sits in `research-agent/.claude/commands/research.md`.